Nervous about being tied to one monitoring vendor, the founder of a fitness-coaching startup has put off instrumenting the Claude calls behind her workout planner. She also wants one picture of a single plan request: the model is asked, a tool fetches the member's past sessions, and the model is asked again.

The Claude API and the Anthropic SDK trace requests with OpenTelemetry, a vendor-neutral standard that most observability platforms support, so her choice of vendor stays open. Two terms describe the data. A *trace* is the complete record of one request as it moves through her system. A *span* is a single step inside that trace, for example a model request or a tool use. One workout-plan request is therefore one trace, and the model requests and the history lookup are spans within it.